**Q: Claude writes a script in programmatic tool calling, fine. Am I the one who runs that script?**

No, the script runs in the code execution container, which is Anthropic-hosted. In programmatic tool calling (PTC) on the Claude API, Claude writes code that invokes tools as functions. Each time the script calls a tool, the container pauses, the call is executed, and the result goes back to the running code.

That pause applies to both kinds of tool. A server-side tool is executed on Anthropic infrastructure, and a client-side tool is executed by your harness (your code that handles tool calls). So you may execute individual calls that the script makes, but not the script itself.